**When Claude looks something up first**

Each time a message arrives, Claude has a choice. It can respond using its training knowledge, known as parametric memory, and whatever is already in the conversation, or it can gather more information first, such as by running a search tool. No turn is exempt from that choice. Information that Claude fetches on its own decision in this way is called agentic context.